Three situations lead to the same skill in the Zoom plugin from Anthropic's knowledge-work-plugins repository. A user may be planning an AI workflow over Zoom data, may be choosing between MCP and REST, or may be defining a hybrid MCP architecture. For each of these the intended skill is setup-zoom-mcp, which lays out the Zoom MCP workflow and settles whether MCP alone is used or is combined with the REST API.